**Q: The project's Claude Code settings allow a command, but my personal settings deny it. The project is more specific, so it wins, right?**

No, your deny wins. Claude Code evaluates deny rules from any settings scope before it looks at allow rules, so the more specific scope gets no priority here. A deny in your user settings (`~/.claude/settings.json`) blocks an allow in the project's `.claude/settings.json`.

It works the same way in the other direction. If your user settings allow a permission and the project settings deny it, the project's deny rule blocks it. Adding an allow rule in another scope never cancels a deny.